Yesterday Birgit left Claude Code running a long job on her WSL2 machine. This morning she finds an empty, read-only file in her project that nobody created, and making a folder with that name fails.

It's a placeholder left by Bash sandboxing, the Claude Code feature that runs Claude's shell commands in a sandbox. On Linux and WSL2, while a sandboxed command runs, 0-byte read-only placeholder files can appear at denied paths where no file existed yet, such as a protected path.

A placeholder can stay behind, for example when the session is moved to the background while a sandboxed background command is still running. Until it's deleted, creating a file or folder with the same name can fail, even in a later session. Birgit's cleanup begins with running `claude doctor` in the folder where the session started.